Most of Aisha's late-night chatting with Claude happens on her phone after nursing shifts, and that is where she wants a prompt to put it down. The controls she needs are break reminders (a nudge after a set amount of daily time with Claude) and quiet hours (light friction during windows she reserves). She configures them in Claude on the web or in Claude Desktop, and they then apply across the web, Claude Desktop, and Claude Mobile. One visit on her laptop therefore covers her phone as well. There she opens Settings > Wellbeing, called Settings > Time and focus in the older layout. Both controls are in beta on Free, Pro, Max, and Ultra plans, and neither one locks her out.